**No analytics grant, yet the totals are on screen**

Organization-wide usage, cost and rate limit figures can appear to a Claude Console user on Claude Platform on AWS whose IAM policy never mentions them. The cause is that certain Claude Console pages skip IAM action checks entirely. On those pages the Admin role and the Developer role get the same view of these three kinds of data. IAM policies therefore limit a Console user only partly, which is why the sign-in action `AssumeConsole` belongs with people cleared for the whole organization.